**Where a Plugin's installation settings are written**

To change the installation settings of a Plugin through the Plugins API, which is available to Claude Enterprise organizations only, write to `/v1/organizations/plugins/{plugin_id}/installation_settings/{target}`. The shorter path is the wrong place for this job, despite its general-sounding name: `POST /v1/organizations/plugins/{plugin_id}`, called Update Plugin, handles the served version through `served_version_id` and writes no installation settings.